A new hire notices that the team's agent script behaves differently on his laptop than on a colleague's, though both have the same repository. He wants to know which files on disk can feed it settings.

In the TypeScript Agent SDK, the `SettingSource` type controls which filesystem-based configuration sources the SDK loads settings from:

```typescript
type SettingSource = "user" | "project" | "local";
```

The value `'user'` means global user settings in `~/.claude/settings.json`. The value `'project'` means shared project settings in `.claude/settings.json`, which are version controlled. The value `'local'` means local project settings in `.claude/settings.local.json`, a file that is gitignored when Claude Code saves a setting to it.

The project file is the shared one, so the user and local files are the first ones he compares with his colleague's. The `settingSources` option of `query()` takes a list of these values.